A portfolio manager wants to flip a valuation between pessimistic, middle and optimistic views by changing one cell. He also wants to be sure that today's share price does not move when he does so.

The dcf-model skill in Anthropic's financial-services repository has Claude arrange its discounted cash flow (DCF) sheet to allow this. The header contains a case selector cell, where 1 is Bear, 2 is Base and 3 is Bull, and a formula-driven display of the case name. The skill's template writes these two rows as follows:

```csv
4,Case Selector Cell (1=Bear 2=Base 3=Bull)
5,Case Name Display (formula: =IF([Selector]=1"Bear"IF([Selector]=2"Base""Bull")))
```

The Market Data block that follows is not case dependent. It holds the current stock price, shares outstanding in millions, market cap as a formula, and net debt, which is shown as net cash if negative.